**Same prompt, two models, different amounts of thinking**

Give Claude Fable 5.1 a prompt that says "answer directly without deliberating," and it usually complies. When Anthropic tested that kind of wording on Claude Fable 5.2, the model still thought at `medium` effort and above. The remedy on Claude Fable 5.2 lies in a request setting instead of the prompt text: remove the line, then lower the effort level, the parameter that sets how deeply the model thinks.